**Q: Claude Code ended my turn with "API returned an empty or malformed response". How do I work out who actually answered the request?**

Read the `Response:` clause in the error, which describes the reply that Claude Code received (v2.1.234 and later include it). Any of these signs means that something between Claude Code and the Claude API replied in its place:

- an HTML body
- no Anthropic request id
- a named server such as `nginx` or `cloudflare`

The fix depends on your setup. If you route through an LLM gateway, test the route with a direct request and repair the hop that returns the non-API response. On a network with a sign-in page, such as guest Wi-Fi, complete the sign-in in a browser and then retry.